The Malwarebytes plugin is listed in the Claude marketplace under the tagline "Check links, phones, and emails for scams." It lets a person verify four kinds of item against Malwarebytes threat intelligence: links, email addresses, phone numbers and domains. The checks happen directly from Claude, so the question about whether a link or number is trustworthy can be asked in the same place the person is already working.